**Q: I was just made owner of our office's organization in Claude for Government. Where do I actually run things from?**

Use the organization admin portal. In Claude for Government, that portal is where an organization owner manages the people, seats and settings for a single organization within an agency. It covers users, roles, seat tiers, usage, billing and Config, which is the page of product settings for everyone in the organization.

Its scope is one organization. Someone who manages multiple organizations across the agency works in tenant administration instead. If your responsibility is your own office's members and their seats, the organization admin portal is the right place.